Controlling how Claude retrieves pages through the Messages API comes down to optional fields on one tool entry. To get citations for fetched content, set `citations` to `{"enabled": true}`. To bound content length in tokens, use `max_content_tokens`. Fetch count is governed by `max_uses`, reachable sites by either `allowed_domains` or `blocked_domains`, and eligible URL origins by `url_sources`. These all belong to the web fetch tool definition, alongside its versioned `type` and the name `web_fetch`.

```json
{
  "type": "web_fetch_20250910",
  "name": "web_fetch",
  "allowed_domains": ["example.com", "docs.example.com"],
  "url_sources": {"client_tool_results": {"type": "none"}},
  "citations": {"enabled": true}
}
```